**Has ChatAndBuild released a tool for tuning prompts across different languages?**

Anthropic's case study described one as in development, not released. At the time, ChatAndBuild, the no-code AI app platform that uses Claude, was building a product called the Language-Optimized AI Development Suite. Its purpose was to help developers automatically optimize their prompts and agent training across languages, with the goal of maximizing capability per token. ChatAndBuild had separately reported that dense languages like Japanese could express complex application requirements in fewer tokens than English.